It is time to replace the tunnel token for a car-dealership parts assistant, and the developer hesitates. The original install of the Helm chart for MCP tunnels on Claude Platform (research preview) used programmatic access with `tunnel.id` left empty, so the chart's setup component created the tunnel. She expects another run to create a duplicate and has drafted a cleanup script.

The script has nothing to do. The first install saved the tunnel's ID in the `mcp-tunnel` Kubernetes Secret. When the setup component runs again, during an upgrade or a token rotation, it takes the ID from that Secret and never makes a second tunnel. To rotate, she increments `tokenVersion`, and the next upgrade applies it:

```yaml
tunnel:
  id: ""
  tokenVersion: "2"
```

She passes `--version` to `helm upgrade` so that a newer chart is not pulled unexpectedly.